One planning choice for the Enterprise Frontier Safeguards beta on Claude Platform can be skipped, but it can never be reversed once made. It switches off some features, and it can enable Access Transparency (a record of Anthropic personnel access to covered data) for good. That choice is attaching a customer-managed key, and neither getting access nor using customer-owned storage is optional in the same way.